**Why do refreshes fail after swapping the operator service account?**

*We replaced our Linked billing app's service account. Now most token refreshes return `unauthorized_client`, but a few return `invalid_grant`. Why two different errors?*

The error depends on the token's state. The operator service account is the non-human account that bills your linked customers in the Linked billing beta on the Claude API. Once you change or archive it, `auth.claude.com` refuses every refresh of a working token with `unauthorized_client`.

Tokens that were already revoked or have expired behave differently:

| What happened to the account | Working token | Revoked or expired token |
| --- | --- | --- |
| Changed | `unauthorized_client` | `invalid_grant` |
| Archived | `unauthorized_client` | Either error |

Since you changed the account, your `invalid_grant` responses point to tokens that were no longer working.